`terraform plan` doesn't reveal one side effect of destroying or replacing an agent with the Anthropic Terraform provider: every deployment of that agent is permanently archived. Repointing those deployments at a new agent in the same apply doesn't prevent it. Terraform's default order destroys the old agent first, and its deployments are archived along with it.